**Q: Shortest cURL command for the old Claude Enterprise token usage report?**

Send only `starting_at`, the one required query parameter, which marks the inclusive start of the range:

```bash
curl -G https://api.anthropic.com/v1/organizations/analytics/usage_report \
    -H 'anthropic-version: 2026-10-21' \
    -H "Authorization: Bearer $ANTHROPIC_API_KEY" \
    -d 'starting_at=2026-09-01T00:00:00Z'
```

With nothing else set, the Claude API uses daily buckets with no grouping, and the range ends at the earlier of now and `starting_at` plus 31 days. The call needs a Claude Enterprise plan and a key with the `read:analytics` scope. This report is legacy, so new integrations should use `GET /v1/organizations/analytics/usage` instead.